A developer who wants a log of the requests that a .NET application sends to the Claude API will not find a logging option in the Anthropic C# SDK. Request logging is done with a middleware that the developer writes. Build it with `Handler.Create()`, and register it when creating the client by setting it in `Handlers`.